**Q: New to this: when Claude uses the iOS Simulator in Claude Desktop on 3P, will it ask me before it builds or taps around in my app?**

That depends on the action and the mode. The simulator appears in Code when an administrator turns on `iosSimulatorEnabled`, on macOS 15 or later with Xcode.

Builds and launches ask for permission. In Auto mode, however, a safety check decides instead, and Auto mode is the default unless `autoModeEnabled` is set to `false`. Bypass mode never asks.

Taps and typing in the simulator don't ask again once they have been allowed. Keep in mind that these tools build and run apps outside Code's sandbox.